**Q: I've shipped on Zoom's Windows SDK before. The Unreal wrapper docs seem to lean on Windows behavior for some methods. How far can I trust what I already know?**

Treat it as an assumption to verify for each wrapper release. According to the Unreal Meeting SDK versioning reference in the partner-built Zoom plugin for Claude (anthropics/knowledge-work-plugins), the docs for the Zoom Meeting SDK Unreal wrapper refer to the Windows SDK's base behavior for unchanged methods. The reference pairs that observation with an instruction: "verify assumptions per wrapper release." Windows SDK knowledge is therefore relevant to those unchanged methods, but the check is tied to the release, so moving to a different wrapper release means verifying the behavior again.